The token exchange is the middle step of Workload Identity Federation (WIF) for Google Cloud workloads calling the Claude API. First the workload asks the metadata server for a Google identity token. It then presents that token at `POST /v1/oauth/token`, which answers with an access token beginning `sk-ant-oat01-` and an `expires_in` value measured in seconds. Finally, the workload sends its Claude API requests using that access token. Users of Claude Models on Google Cloud (Anthropic managed) do not need this setup and authenticate with Google Cloud credentials instead.